**Q: Does the Claude Cookbooks repo have anything for reviewing pull requests automatically, say from a CI job?**

Yes. The anthropics/claude-cookbooks repository on GitHub includes a slash command file at `.claude/commands/review-pr-ci.md`. Its job is to review a given pull request and then post that review to GitHub. The command is designed for CI and other automated environments, and its frontmatter description says so directly: "Review a pull request and post the review to GitHub (CI/automated use)". It takes one argument, the number of the pull request to review, which the file refers to as `$ARGUMENTS`. That placeholder appears in the GitHub CLI calls the command runs, such as `gh pr view $ARGUMENTS`.